`conflicting_memory_id` comes with the `409` `memory_path_conflict_error` that `memories.create` returns in Claude Managed Agents (beta). A memory is a text document in a memory store, created at a `path`, and this error means that another memory already occupies the requested `path`. Repeating the create call at that path does not change the existing document. Changes to an existing memory are made by ID with UpdateMemory:

```
POST /v1/memory_stores/{memory_store_id}/memories/{memory_id}
```